A site reliability engineer collects logs from a dozen Model Context Protocol (MCP) servers. Every server records tool calls in its own shape, so she maintains a separate parser for each before anything reaches the company's monitoring system.

Her problem belongs to the audit, observability, and compliance scope of the MCP Enterprise Interest Group. The group explores standardized audit trail formats for MCP tool invocations and integration with enterprise SIEM (security information and event management) and observability platforms. The same scope covers evidence generation for compliance frameworks (SOC 2, HIPAA, GDPR, EU AI Act) and sector-specific patterns such as PHI handling and BAA-scoped data flows in healthcare environments.

This work is exploration of requirements, and the group does not write specifications itself. She can describe her parser sprawl as a case for a common audit trail format.